**Where do I look up our Anthropic organization ID? I need it for a Google Cloud KMS key.**

There are two places, depending on the product you sign in to. In the Claude Console, it's on the Organization settings page at `https://platform.claude.com/settings/organization`. In claude.ai, open **Organization settings** and go to the **Organization and access** page.

For a customer-managed encryption key (CMEK), the value you want is the UUID without the `org_` prefix. Whoever creates the Cloud KMS key needs it, since the key is labeled with that ID in lowercase, so hand it over if key creation is someone else's job.